**Somebody told me Claude Fable 5 is "legacy," which I took to mean it's already dead. My requests still work, though. How do I check what state a model is really in?**

Legacy doesn't mean retired. Claude Fable 5 (`claude-fable-5`) has the status "Active (legacy)": it is still available, with retirement not sooner than June 9, 2027, although Anthropic suggests that you consider migrating to Claude Fable 5.2, the current Fable model.

To check for yourself, open "Model deprecations" in the Claude Platform docs at https://platform.claude.com/docs/en/about-claude/model-deprecations. It gives the lifecycle status of every Claude model, Claude Fable 5 among them, so the same lookup works for any other model you depend on. Retirement commitments appear on that page as well.